The `'content'` key of a `user.custom_tool_result` event holds the output that a custom tool returns to a Claude Managed Agents session. Its value is an array of content blocks, such as a text block with a `'type'` and a `'text'` entry. PHP code delivers the event with `$client->beta->sessions->events->send()`, where `$event` is the `agent.custom_tool_use` request being answered:

```php
$client->beta->sessions->events->send(
    $session->id,
    events: [
        [
            'type' => 'user.custom_tool_result',
            'customToolUseID' => $event->id,
            'content' => [['type' => 'text', 'text' => 'All 42 tests passed.']],
        ],
    ],
);
```

No result may be sent for a call whose `evaluated_permission` is `deny`. A call marked `ask` needs confirmation before the tool is run.